Channel setup errors in the Claude Tag API (beta, Claude Enterprise organizations only) number three, and each has its own HTTP status:

- `slack_channel_set_up_settings_refused`: `400`
- `slack_channel_set_up_environment_not_found`: `404`
- `slack_channel_set_up_settings_conflict`: `409`

A setup request first sets the Slack channel up and then applies its settings. Any of these codes means that the first step succeeded and the second didn't.